**The shape of a browser action in Anthropic's beta Messages API**

The beta Messages API (`POST /v1/messages`) represents browser actions with a union type named `BetaBrowserToolUseBlock`. All members of the union share one envelope: `type` is `"tool_use"`, `id` is a string, `name` identifies the action, `toolset_name` is `"browser"`, and `caller` is an optional value of type `BetaToolUseCaller`. Apart from the value of `name`, the part that differs between actions is `input`, which has its own type for each one.

Three actions that gather information show how much `input` can vary. The simplest is `screenshot`, which captures the current browser viewport and accepts nothing except an optional `tab_id`:

```json
{
  "type": "tool_use",
  "id": "call_1",
  "name": "screenshot",
  "toolset_name": "browser",
  "input": {}
}
```

The `find` action adds a required `query` string, a natural-language description of the element or elements wanted, such as "search bar" or "add to cart button". It also takes an optional `tab_id`, and it returns up to 20 matches, with element references.

```json
{
  "type": "tool_use",
  "id": "call_2",
  "name": "find",
  "toolset_name": "browser",
  "input": { "query": "search bar" }
}
```

The `read_network` action, typed as `BetaBrowserReadNetworkToolUseBlock`, looks at traffic instead of the visible page. Like `screenshot`, it has an optional `tab_id` as its one input. It returns one line per network request, covering method, URL, status, MIME type and timing. The requests it reports are those recorded since the driver attached to the tab and since the last read. For a tab that predates the attach, an empty result does not mean that no traffic occurred.